Onboarding notes at a weather-data startup claim that nothing typed into Claude Code is stored "because we're on Claude Enterprise." A new hire working on the forecast dashboard wants to know whether the plan alone makes that true.

It does not. Claude Code used through Claude Enterprise is covered by an offering called ZDR for Claude Code on Claude Enterprise, and only when Anthropic has enabled it for the organization. ZDR (zero data retention) means prompts and responses are not stored at rest after the response returns, with exceptions for complying with law and combating misuse.

This offering is separate from the Legacy ZDR arrangement for the Claude API, which covers Claude Code used with a Commercial organization's pay-as-you-go API keys. The new hire should verify that enablement happened, and can find how to request it, along with the disabled features, at code.claude.com/docs/en/zero-data-retention.